**Network admin here. A developer's Claude Platform MCP tunnel won't connect, and they suspect my firewall. What traffic should I be allowing?**

Allow outbound TCP/UDP on port 7844 to the tunnel edge. MCP tunnels on Claude Platform, currently in research preview, depend on that outbound connection, and a firewall blocking port 7844 is one of the common reasons a tunnel fails to connect. Check your rules for both protocols, TCP and UDP, in the outbound direction.

Ask the developer for the cloudflared logs too, because those are the first thing to read when a tunnel won't come up. If port 7844 turns out to be open, the other common cause is on their side: a `TUNNEL_TOKEN` that is missing, expired, or copied incorrectly.